`Upload::from_bytes()` takes two arguments in the Anthropic Rust SDK (beta): content held in memory and a file name. It is not awaited. Its counterpart, `Upload::from_path()`, reads a file from disk and does need `.await?` before anything is chained onto the result. Either one is followed by `.content_type(...)` to set the file's type:

```rust
// Memory, no await:
let upload = Upload::from_bytes("Crabs walk sideways.", "notes.txt").content_type("text/plain");
// Disk, awaited:
let upload = Upload::from_path("report.pdf")
    .await?
    .content_type("application/pdf");
```